`git grep` runs under the C locale in most commands that Claude runs on macOS, following a change in Claude Code 2.1.314 on October 30, 2026. The purpose was to avoid a reported memory leak in macOS's regex library on files that aren't valid UTF-8. The change was specific to macOS and covered most of Claude's commands, not all of them.